The Safety Case response file in Enterprise Frontier Safeguards (beta), your team's written answer to a Safety Case, has format rules beyond its fields. It must be plain JSON of at most 256 kB, with no byte order mark and no key that appears twice, and it must use your bucket's default encryption. Windows PowerShell 5.1 adds a byte order mark. That makes the file invalid, and Anthropic treats it as no response.